**If I set up MacOS-MCP, will I have to write my own code for things like moving the mouse or typing, or does that come ready-made?**

Those come ready-made. MacOS-MCP, the open-source MCP server for macOS desktop interaction in the Claude marketplace, ships with pre-built tools, which its listing describes under the heading "Rich Toolset for Desktop Automation." The tools cover five areas: application control, mouse and keyboard input, scrolling, shell commands and desktop state capture. Mouse movement and typing both fall under mouse and keyboard input, so an agent has them from the start, along with the means to control apps, scroll, run commands in a shell and capture what state the desktop is in.